Getting CKEditor 5, a rich-text editor, running in a JavaScript project involves several decisions and steps. There are three install methods to choose among (npm, CDN and ZIP) and an editor type to settle on. Framework wrappers have to be connected, editor plugins and toolbar items configured, CSS loaded, and a license key set for either the premium or the free (GPL) edition. All of these steps are covered by the CKEditor plugin for Claude.